A podcast production tool has Claude start several slow audio jobs. Its developer polls them with a sleep loop, and a short job's output goes unnoticed until the next check.

In a Python async tool loop, which calls the Claude Messages API directly while slow tools run in the background, `futures.wait` handles this. With `return_when=futures.FIRST_COMPLETED`, it waits until one call finishes or the timeout passes. Here `running` is a dict of futures keyed by `tool_use_id`:

```python
from concurrent import futures

futures.wait(running.values(), timeout=seconds, return_when=futures.FIRST_COMPLETED)
for tool_use_id, future in list(running.items()):
    if not future.done():
        continue
    del running[tool_use_id]
    # build the final tool_result for this call
```

The loop then removes every done future, so several may be collected in one pass. Each gets a final `tool_result`: its output on success, or `"status": "failed"` if it raised. Unfinished calls stay in the dict.